**Troubleshooting: latency results are marked "quality not checked"**

*Symptom.* A `/claude-api latency-optimize` report on a Claude API application shows shorter timings, yet no change is described as a win, and every result carries the words "quality not checked".

*Cause.* The project has no eval, meaning no test that shows whether output quality held after a change. A win needs two pieces of evidence on the workload in question: a measurement showing that the wait fell, and an eval showing that quality held. With the second missing, timings indicate a direction only. This applies to every change, caching and streaming included, since none is safe while unchecked. Seconds are also never quoted as a gain unless they were measured.

*Fix.* Run `/claude-api build-eval`, which builds an eval for a project that lacks one. The latency workflow offers it once and, on a yes, continues with it in the same session.

*What can proceed meanwhile.* The profile of where time goes, the list of options and the proposed diffs need no eval. Options least likely to alter answers are listed first, and those most in need of a quality check are marked.

*If an eval cannot be built now.* Use a cheap check: take a sample of real inputs and compare the outputs from before and after the change next to each other. This gives something to inspect, but the results keep their label.

*Shipping anyway.* Whether to ship an unchecked change is the developer's decision, and the diff is made on request. The label then travels with the work, appearing on the diff, in the report and in any commit message.